**Holding an SDK version while code depends on the old Files types**

Some integrations are written against the Files API's beta-era types, such as a list response of `{ data, has_more, first_id, last_id }`. Such code should stay on an SDK release from before the Files beta namespace changed, and upgrade after it stops using those types. The cutoffs are Python 1.2.0, TypeScript 0.122.0, C# 12.44.0, Go 1.68.0, Java 2.59.0, PHP 0.45.0 and Ruby 1.67.0. Below these versions, the beta namespace's types match what the `files-api-2025-04-14` header returns.